The Windsor.ai plugin's page in the Claude marketplace lists the tools that the plugin provides to Claude. Among them are `get_data`, `get_fields`, `get_options`, `get_custom_fields`, `create_custom_field`, `list_actions`, `execute_action`, `upload_files`, `get_connectors`, `get_connector_authorization_url` and `get_connector_connect_info`. The plugin is described as letting Claude query 350+ data sources and change campaigns, posts and listings.